Attaching a private network to an MCP tunnel on Claude Platform, a research preview feature, takes two containers on your side: cloudflared, which makes the outbound connection, and the proxy, which routes requests to your MCP servers. The pair serves exactly one tunnel, and you can run copies of it on several hosts to improve availability. Together these two containers are called the tunnel stack, also written as "the MCP tunnel stack" or "the tunnel deployment".